**An MCP server connects with static headers only in Claude Code**

When a project's MCP server comes up with nothing but its static `headers`, the folder may be untrusted. A `claude -p` or SDK session in a folder you never trusted signals this on stderr with `headersHelper not run`, once for each affected server. An interactive session under a trusted parent folder shows the workspace trust dialog again instead, and accepting it lifts the hold. The item Claude Code withheld is the server's `headersHelper` in `.mcp.json`.